**I like to start my day with a quick write-up of what happened while I was asleep. Doesn't the Equity Research plugin for Claude list something like that?**

It does, under the name Morning Note, which is one of four uses shown in the Claude marketplace listing for the Equity Research plugin. The example prompt reads:

"Generate a morning note summarizing overnight developments and key catalysts"

The note requested there summarizes two things, overnight developments and key catalysts. No company or sector is named in this prompt. The other three uses in the Equity Research listing are Earnings Analysis, Initiating Coverage, and Idea Generation, whose examples mention AAPL, Shopify, and the enterprise software sector respectively.